# Pre-launch checklist: a custom tool that hands back links

Use this list before shipping a Claude Managed Agents agent (beta, header `managed-agents-2026-04-01`) that combines async tools, web fetch and a custom tool whose results contain URLs. A typical case is a catalog lookup tool that returns the address of each product's manual.

**1. Find every place where the design assumes a tool result is enough.** Web fetch works with async tools, but there is a rule about URLs in results. A URL inside a custom tool's result might not count as a URL that appeared in the session. A flow of "the lookup returns a link, then the agent fetches it" depends on something the platform doesn't promise.

**2. Sort the links by need.** Some URLs are only there for the agent to quote in its answer. The remaining steps apply to the ones the agent must fetch.

**3. Add a check in your application.** For each URL that has to be fetched, confirm that it is one you expect. For the catalog tool, that could mean the address points to the site where your manuals are published.

**4. Send the URL in a `user.message`.** This comes after the check, never in place of it. A URL that fails the check isn't sent.

**5. Decide how you will confirm the flow ran.** OpenTelemetry spans are supported with async tools, but they don't cover every call. A call that has no event has no span either. If your test plan says "count the spans to see how many calls were made", it will leave out any call without an event, so treat that number as the count of traced calls only.